To check the result of changing a Claude API telemetry destination (an OTLP/HTTP endpoint that receives OpenTelemetry spans), read the response body. Delivery status appears in `delivery_health.traces` as `last_error`, `last_error_at` and `last_success_at`. Traces settings appear in `traces` as `content_mode`, `enabled`, `endpoint_url` and `max_content_bytes`. The remaining fields are `id`, `type`, `display_name`, `endpoint_url`, `header_names`, `state`, `workspaces`, `created_at` and `updated_at`. A successful call to the beta endpoint `POST /v1/organizations/telemetry_destinations/{destination_id}` returns all of this as a `BetaTelemetryDestination` object.